**Decision guide: which variable to set in the commerce-agents examples**

The demos in Anthropic's anthropics/commerce-agents repository are configured through environment variables, which the API reads at startup. Find the goal below and set the matching variable.

**You want a staff member to approve changes by typing in chat.** Set `MERCHANT_REQUIRE_HOST_APPROVAL` to `0`. Left at its default, `1`, a change staged by the merchant agent, the back-office agent, is applied only through the preview card's button.

**You want the retail analysis delegate to run code.** Set `MERCHANT_ANALYSIS_CODE_EXECUTION` to `1`, which mounts the hosted code execution tool in that delegate. The default is `0`.

**You want that delegate on a different model.** Name the model in `MERCHANT_ANALYSIS_MODEL`; when it is unset, the delegate uses the main model. Both analysis variables are read in `retail/api/agent_config.py`.

**You need the API to answer under another host name.** List the extra Host values, separated by commas, in `DEMO_ALLOWED_HOSTS`. They are accepted in addition to `localhost` and `127.0.0.1`.

**You need to see what is sent to the model.** Change `DEMO_LOG_LEVEL` to `DEBUG`, which adds each request and response. The default, `INFO`, writes one line per model call.

**You have a key and must decide where to put it.** Either `ANTHROPIC_API_KEY` or `ANTHROPIC_AUTH_TOKEN` supplies chat credentials. The order of precedence is the environment first, then `<vertical>/.env`, then the repo-root `.env`. If nothing is set, the client credential chain applies.

**You want the credential chain regardless of any keys.** Use `COMMERCE_DEMO_AUTH=sdk`, so that the `.env` files are skipped and the key variables are cleared. The `--federated` option of `run_demo.py` sets this value.